**List cost in Claude Managed Agents**

List cost is the running dollar total that a Claude Managed Agents (beta) session's budget is compared against. The platform computes it continuously at public list rates from three components. Model tokens are priced at each served model's list price. Web searches are priced at $10 USD per 1,000 searches. Session running time is priced at $0.08 USD per hour.